**How to Use the spArxx.io Connector from an AI Conversation**

The spArxx.io connector registers blockchain timestamps for creative work. It is built on MCP, the open standard that Claude uses for secure, authenticated tool access. Using it involves the following steps.

**1. Have a person provision the account.** Connecting gives the AI access to the tools, but it does not remove the human step: a person still has to provision the account behind the connection. spArxx.io says that it designed things this way deliberately, because a registration "only means something with a human behind it."

**2. Learn the tool names.** The connector exposes six tools:

- `create_timestamp`
- `get_balance`
- `get_evidence`
- `get_pricing`
- `list_evidence`
- `verify_certificate`

**3. Account for the cost.** spArxx.io prices its service in a unit called spArks. An agentic timestamp, meaning one registered through an AI agent, costs 20 spArks, or about $0.20. According to spArxx.io, that is the lowest rate on its platform. At that rate, five timestamps come to 100 spArks, or roughly $1.

**4. Ask for the work in the chat.** With the connector in place, the AI can do four kinds of task mid-conversation: register timestamps, check the user's balance, retrieve receipts and verify blockchain anchors. The user does not have to switch to another app for any of them.